When `deletion_protection` is on for a resource, the Anthropic Terraform provider answers any attempt to destroy or replace it with an error. A plan fails, with nothing destroyed, if `terraform destroy` or a deleted resource block would remove the protected resource. Replacement is blocked as well: some configuration changes replace a resource, and a plan that contains such a change to a protected resource fails too.